**The LLM judge in the Claude Cookbook RAG guide**

The LLM judge in the Claude Cookbook guide "Retrieval augmented generation" (July 2, 2024) is a Claude model that compares each generated answer with a reference answer and marks it correct or incorrect. In the recorded run, Claude 3.5 Sonnet filled that role. It accepted answers that used different wording or added extra detail, provided nothing contradicted the reference. It rejected an answer that offered general best practices for organizing test cases where the reference gave specific, critical steps for using the Anthropic Evaluation tool.